A finance manager at a furniture distributor spends part of every week pulling figures from the company's consolidated books so she can answer questions from the leadership team. She already uses Claude for drafting memos and wonders whether it could work with those numbers directly. Her company keeps its consolidated financial data in Datarails FinanceOS, and Claude's plugin marketplace has a listing for exactly that system at claude.com/marketplace/plugins/datarails-financeos. The listing describes its purpose in one line: "Query and analyze your company's consolidated financial data from Datarails FinanceOS." The page carries an "Add to Claude" link, which is where she would start. Once it is added, Claude can be asked to query and analyze the same consolidated data that she has been exporting by hand.